**Before I write my own pagination wrapper around the Claude API's list calls in Ruby, is there something built in?**

There is, so skip the wrapper. The Claude API paginates its list methods, and the Anthropic Ruby SDK attaches an auto-paginating iterator to each list response. Calling `auto_paging_each` on the page walks the items and requests further pages whenever it needs them:

```ruby
anthropic = Anthropic::Client.new
page = anthropic.messages.batches.list(limit: 20)

first = page.data[0]
puts(first.id)

page.auto_paging_each { |batch| puts(batch.id) }
```

The two access styles serve different jobs. `page.data[0]` reads one item out of the page you already have. `auto_paging_each` is the one that continues past that page, so you never request successive pages by hand.